A time limit on a Linux host ends the Claude Code engine of a Claude Desktop SSH remote session when the limit is reached. The engine runs on the host and normally finishes its current turn, which is Claude's work until it finishes responding, even after Claude Desktop disconnects. With a time limit in place, a turn that is still running at the limit can be lost.